**Budget increases need sign-off at my company, which can take a day or two. Will a Claude Managed Agents workflow run that paused at the budget wait that long?**

It might not. A workflow run (one execution of an agent-written workflow, part of the dynamic workflows beta) has a lifetime, and pausing doesn't suspend it. If approval arrives after the lifetime has passed, the run can already have ended with `timeout_error`.

The lifetime is 24 hours by default. The agent can set a different one, but no event tells you what it chose, so the event stream won't give you the deadline. Time spent working counts as well: a run on the default lifetime that pauses after 20 hours has about four hours left.